**Decision guide: when Vercel reached for a skill, and what sits beside it**

Skills are packaged know-how for agents, published by Anthropic as an open spec. MCP and memory are other ways to give a coding agent context. These questions follow the choices that Vercel's Chief of Software, Andrew Qu, described to Anthropic.

**Is the material basically documentation?** Vercel faced this with a "web bible," one web engineer's record of all he knew about performance. Blog docs felt too slow and an MCP server felt too heavy. With Skills only a couple of months old, Qu helped rebundle it as a skill with nested directories. This React best practices skill, the first he helped build, drew millions of impressions.

**Is it a task the team repeats?** Qu advises turning it into a skill. For a new front-end page with authentication and a header from elsewhere, that means capturing layout, what to reuse, what to reference and how data fetching works.

**Could someone else have written it already?** His lower-lift route is to search a registry like skills.sh for skills that suit the stack, such as Anthropic's official front-end design skill.

**Must a team choose between skills, MCP and memory?** Qu does not think any of them replaces another. The Vercel plugin for Claude Code combines the Vercel MCP, skills for Vercel's libraries and platform, and built-in sub agents.

**Will the skill last?** Qu hopes many current ones eventually become obsolete. He expects advice on using `useEffect` correctly or refactoring a component to prevent waterfalls to be baked into models' preferences, while the skills people write grow more complex. He likens this to moving from JavaScript and jQuery to React to Next.js, with current skills as near-primitives to be composed into fuller experiences.